Lena maintains a desktop assistant that connects to many Model Context Protocol (MCP) servers, some recently updated and some old. After she added a check for the field that labels each reply's kind, the app started throwing errors on every reply from the older servers.

The field is `resultType` on the MCP `Result` object. It tells the client what type of result arrived, so the client can decide how to parse it. Servers implementing protocol version 2026-07-28 MUST include it. Servers on earlier protocol versions do not send it, and for backward compatibility the client MUST treat the absent field as `"complete"` in that case.

Lena's fix is a default for results from those earlier servers:

```ts
const resultType = result.resultType ?? "complete";
```

The value `"complete"` means the request succeeded and the result holds the final content.